**Q: First time setting up the local Microsoft 365 connector for Claude Desktop on 3P, and sign-in stops at `AADSTS65001`. Is there something to fix on the user's machine?**

No, the fix is in Microsoft Entra. `AADSTS65001` means admin consent is required: the Microsoft Graph delegated permissions on the local-mode app were never admin-consented. The local-mode app is the registration you created specifically for the local connector, and its client ID is the `clientId` in the connector's `managedMcpServers` entry.

Go back to that app registration and have an administrator grant consent for its Graph delegated permissions. Then have the user sign in to the connector again.